**An extra beta on requests you never edited**

After refusal retries are added to a Claude SDK client, handled requests carry `fallback-credit-2026-07-01` even though the calling code never named it. In Go and PHP that's fixed behavior with no option behind it. In the other five languages (C#, Java, Python, Ruby and TypeScript) the value is only a default, applied to every request that the beta client-side refusal fallback middleware handles, and the option that holds it is `betas`.